`SearchResultBlockParam` in the Claude Python SDK builds a citable search result that a custom tool can return. It comes from `anthropic.types`, as do `TextBlockParam` and `ToolResultBlockParam`. Below, `response` is Claude's tool-calling reply, `tool_use` its tool call block and `messages` the running conversation. Claude's turn is appended first, the tool result second, and the API is then called again.

```python
from anthropic.types import TextBlockParam, SearchResultBlockParam, ToolResultBlockParam

results = [
    SearchResultBlockParam(
        type="search_result",
        source="https://docs.company.com/product-guide",
        title="Product Configuration Guide",
        content=[TextBlockParam(type="text", text="The default timeout is 30 seconds.")],
        citations={"enabled": True},
    )
]
messages.append({"role": "assistant", "content": response.content})
messages.append({
    "role": "user",
    "content": [
        ToolResultBlockParam(type="tool_result", tool_use_id=tool_use.id, content=results)
    ],
})
final_response = client.messages.create(
    model="claude-opus-5", max_tokens=1024, messages=messages
)
```